**What the BAA covers on Claude Platform beyond the Messages API**

Coverage under Anthropic's Business Associate Agreement (BAA) on the first-party Claude API reaches past the Messages API. For a HIPAA-ready API organization whose BAA version was accepted after 4/1/26, five further features count as Eligible Services. Computer Use is one of them. The remaining four are APIs: the Compliance API, the Org Management API, the Models API and the Token Counting API. The API's Computer Use feature should not be confused with Claude Code Computer Use (beta), which the BAA does not cover.